**Q: Isn't ToolUniverse just another tool that summarizes scientific papers?**

No. ToolUniverse, which Claude can use through a desktop extension in the Claude Desktop App, is an ecosystem for building AI scientists and AI agents for science. These agents work alongside researchers: they generate hypotheses, convert those hypotheses into research plans that can be executed, run scientific tools, and keep updating their analyses. A one-off summary is the kind of output that ToolUniverse sets out to go beyond. Its AI scientists explore large hypothesis spaces, weigh competing hypotheses against each other, and iterate through fast-to-slow cycles of analysis.